**We're a small PE shop. I thought the Cowork finance plugins were just for valuation models. Is there anything for the deal process or for our portfolio companies?**

There is. Valuation models come from the core financial analysis plugin, but Anthropic's financial services set for Cowork also has a private equity plugin built for your kind of work. It sources and screens deals, runs due diligence checklists, and drafts IC memos (investment committee memos). For companies you already own, it monitors portfolio company KPIs. The private equity plugin is an add-on that builds on the core, so install financial analysis first and private equity after it. A qualified professional should review any AI-generated analysis before it goes into an investment decision.